**Looking at the Make plugin for Claude, it seems I can look up connections and teams but there's no tool to create or delete them. Have I read that correctly?**

Correct. For those two kinds of Make objects, the plugin lists only list and get tools: `connections_list` and `connections_get` for connections, and `teams_list` and `teams_get` for teams. No create, update or delete tool appears for either one. That sets them apart from scenarios, data stores and data store records, for which the Make plugin does list create, update and delete tools such as `scenarios_create`, `data-stores_update` and `data-store-records_delete`.